Progress Notification and Logging Message Notification

Progress Notification and Logging Message Notification are two message types in the Model Context Protocol (MCP). A Progress Notification gives updates on long-running operations. A Logging Message Notification carries system log messages. Both belong to MCP's notification category, which means that they are one-way JSON messages that inform about events and do not require a response.